A customer finally answers last week's questions, and a junior estimator pastes the reply into a brand-new chat with no files attached. He hopes he won't have to upload the drawings and start over.

He doesn't have to. In its ingest step, the customer-inquiry-intake skill in the Claude for Manufacturing plugin has Claude check the Open work page before building any intake form. Claude looks under `## Open inquiries` for the RFQ reference (the identifier of the customer's quote request), or for the customer and part. If the inquiry is there, Claude resumes that form at its `paused_at_step` rather than starting a new one, and the reply's first line says so. The skill's example is: "Picking up EH-RFQ-0912 from your Open work page, paused at step 5." An answer pasted into a new chat with nothing attached is enough to resume.